**How to approve Claude's Microsoft 365 connector on a Team or Enterprise plan**

These steps apply to work or school accounts, which must belong to a Microsoft Entra tenant. Steps 1 and 2 are required and happen in this order. Steps 3 to 5 tighten access.

1. **Enable the connector in Claude.** An Owner opens Organization settings > Connectors > Browse connectors and adds "Microsoft 365." Team members have no access before this approval.

2. **Grant consent in Entra.** A Microsoft Entra Global Administrator authenticates individually and consents on behalf of the whole organization. One-time administrator consent is needed on every Claude plan; the Owner's approval is the extra layer on Team and Enterprise.

3. **Review user consent.** To keep people from approving other apps' access to Microsoft 365 data on their own, a Global Administrator goes to Entra ID > Enterprise apps > Consent and permissions > User consent settings and selects "Do not allow user consent."

4. **Decide who can connect.** The connector uses two Claude applications in Entra. If the tenant allows user consent, set Assignment required on both, so that approval of their permissions is reserved for administrators. From then on, only assigned people can use the connector. A Conditional Access policy scoped to specific security groups is another supported route to group-based access.

5. **Check multi-factor authentication (MFA).** MFA is enforced at the moment a member signs in to connect. An existing policy can miss that sign-in, for instance when it targets specific applications or has conditions that can skip MFA there. In that case, add a separate policy, without conditions, that requires MFA for the two Claude applications.